Four tools make up the set offered by the plugin that lets business data from hundreds of sources be analyzed within Claude. Two of them, `list-dataflows` and `get-dataflow`, are named after data flows, while the other two are `get-schema` and `get-data`. All four are listed under the Coupler.io plugin in the Claude marketplace.